**We're pinned to `claude-sonnet-4-6` and use `claude-haiku-4-5-20251001` for small jobs. Do we need to upgrade before using GitHub in Claude Managed Agents?**

No, both IDs are supported for GitHub access in the Managed Agents beta. The full list by family:

- Sonnet: `claude-sonnet-5-6`, `claude-sonnet-5-5`, `claude-sonnet-5`, `claude-sonnet-4-6`
- Haiku: `claude-haiku-5-5`, `claude-haiku-4-5-20251001`
- Opus: `claude-opus-5-6`, `claude-opus-5-5`, `claude-opus-5`, `claude-opus-4-8`, `claude-opus-4-7`, `claude-opus-4-6`, `claude-opus-4-5-20251101`
- Fable: `claude-fable-5-2`, `claude-fable-5-1`, `claude-fable-5`
- Mythos: `claude-mythos-5-2`, `claude-mythos-5-1`, `claude-mythos-5`, `claude-mythos-preview`

The chosen ID goes in the `model` argument when you create the agent, which in Python is `client.beta.agents.create`. You can keep your current models for now, and the newer Sonnet and Haiku entries are supported whenever you decide to move.